Fatima teaches a bootcamp unit on shipping web apps, and her students deploy to Railway using Claude Code. Planning her lessons, she wants to know which topics the tooling has reference material for.

The Railway plugin for Claude Code contains five reference modules, which its marketplace listing says cover every aspect of Railway management:

1. Project and service setup.
2. Code deployment with build log streaming.
3. Environment and variable configuration, including template syntax.
4. Operational monitoring with metrics and log queries.
5. Direct access to Railway's API and documentation.

Fatima can line her sessions up with these five topics. A lesson on monitoring, for instance, corresponds to the fourth module and could use the listing's example prompt "Show CPU and memory metrics for my service".